Google's remote MCP (Model Context Protocol) servers give Claude access to an organization's BigQuery data and other Google data when Claude Desktop is deployed on third-party inference. The BigQuery server, for example, is reached at `https://bigquery.googleapis.com/mcp`. An administrator sets up the connection in the Enterprise Admin Console, and it authenticates with an OAuth client that the organization creates in its own Google Cloud project.